Solving a problem once and letting the entire company use and improve the result is how Deepgram handles reusable solutions in its work with Claude: each one is written up as a SKILL.md file and placed in the shared deepgram/agents repository. The same pattern covers tasks outside coding, where a Slack message can become an Asana ticket or an incident investigation.